Devon became his construction firm's unofficial software administrator. Colleagues ask him how features of their work tracker behave, and his manager wants the repetitive hand-offs between estimating and purchasing to happen automatically. Editing tasks one at a time is not what he needs help with.

The monday.com AI Connector, listed in the Claude marketplace, goes beyond day-to-day work management in four ways. It lets agents answer questions using monday.com's official knowledge base. It lets them plan and build automations and multi-step workflows. Agents can run code actions and save them for reuse. They can also configure other monday.com agents.

Devon's colleagues' questions fit the first of these, since the answers draw on monday.com's own official material. The estimating-to-purchasing hand-off fits the second: an agent can both plan the multi-step workflow and build it.